# Worked Example: Watching a Remote User and Recording to the Cloud

This example follows the complete navigation walk-through that the partner-built Zoom plugin (anthropics/knowledge-work-plugins) gives for the Zoom Video SDK for Linux. The goal is to subscribe to the first remote participant's raw video and then start audio and cloud recording.

```cpp
// Level 1: SDK Singleton
IZoomVideoSDK* sdk = CreateZoomVideoSDKObj();
sdk->initialize(init_params);
sdk->joinSession(session_context);

// Level 2A: Session Info
IZoomVideoSDKSession* session = sdk->getSessionInfo();

// Level 3: Users
IZoomVideoSDKUser* myself = session->getMyself();
IVideoSDKVector<IZoomVideoSDKUser*>* remote = session->getRemoteUsers();

// Level 4: Subscribe to remote user's video
IZoomVideoSDKUser* remoteUser = remote->GetItem(0);
IZoomVideoSDKRawDataPipe* videoPipe = remoteUser->GetVideoPipe();
videoPipe->subscribe(ZoomVideoSDKResolution_720P, videoDelegate);
```

Each call supplies the object needed for the next. The SDK object is created, initialized and joined to a session; the session comes from `getSessionInfo()`; and `getRemoteUsers()` returns a vector of users, the same type that `getAllUsers()` returns, whereas `getMyself()` returns a single user. Item 0 of the vector provides the video pipe, the object that delivers that user's raw frames.

The `videoDelegate` argument is an instance of a subclass of `IZoomVideoSDKRawDataPipeDelegate`. Frames reach its `onRawDataFrameReceived(YUVRawDataI420* data)` override in YUV420 form, and on/off changes reach `onRawDataStatusChanged(RawDataStatus status)`. Calling `videoPipe->unSubscribe()` ends the subscription.

The example then uses helpers, which it labels Level 2B. It starts audio and subscribes for raw audio callbacks, and it begins cloud recording only when the permission check returns success.

```cpp
IZoomVideoSDKAudioHelper* audio = sdk->getAudioHelper();
audio->startAudio();
audio->subscribe();  // For raw audio callbacks

IZoomVideoSDKRecordingHelper* rec = sdk->getRecordingHelper();
if (rec->canStartRecording() == ZoomVideoSDKErrors_Success) {
    rec->startCloudRecording();
}
```